**So our designer sent me a screenshot of a customer editor screen, and I have to build it in Vaadin Flow. I assumed Claude's Vaadin Skills plugin could only lay out forms from a Figma link. Am I stuck?**

You're not stuck, because a Figma link is only one of the accepted inputs. The vaadin-form-layout skill in the Vaadin Skills plugin works from any spec source, and its description names a Figma URL, a screenshot, text or a prompt. From that spec it builds the visual structure and layout of a form, entity editor or data-entry view in Vaadin Flow (Java). A customer editor supplied as a screenshot matches both the kind of view and the kind of input that the skill describes.